**Enterprise Frontier Safeguards: a shared destination for Transcripts and Safety Cases**

Enterprise Frontier Safeguards (EFS), currently in beta, offers customer-owned storage, which keeps a workspace's Sealed Safety Data in a bucket in your own cloud account. That bucket can also receive the workspace's Transcripts and Safety Cases. The two are handled as a pair: they go to the same bucket, and you can't choose one without the other. Setup has two steps in a fixed order. First check that the bucket can receive Transcripts and Safety Cases, and then select it for the workspace.